The bakery that Farida manages is switching to summer opening times. The map entry that customers check still shows the old hours, the photos are dated, and several reviews have gone unanswered.

That entry is a Google Business Profile, the Google Maps listing, and the `business-profile` component of the OG Ads Manager plugin covers it with Opus Growth. The plugin's page in the Claude marketplace names locations, details, hours, categories, services, photos and videos, posts, reviews and replies, verification and performance insights.

All three of Farida's tasks are on that list, so she can update the hours, refresh the photos and reply to reviews from Claude. OG Ads Manager's listing says every change to public content returns a preview first and applies only after the user confirms. Data reads run without a preview.